Two Haiku models, `claude-haiku-4-5-20251001` and `claude-haiku-5-5`, can reason through a problem before replying on the Claude API. So can four Sonnet models (`claude-sonnet-4-6`, `claude-sonnet-5`, `claude-sonnet-5-5`, `claude-sonnet-5-6`) and seven Opus models (`claude-opus-4-5-20251101`, `claude-opus-4-6`, `claude-opus-4-7`, `claude-opus-4-8`, `claude-opus-5`, `claude-opus-5-5`, `claude-opus-5-6`). Fable adds `claude-fable-5`, `claude-fable-5-1`, and `claude-fable-5-2`, and Mythos adds `claude-mythos-preview`, `claude-mythos-5`, `claude-mythos-5-1`, and `claude-mythos-5-2`. Together they make up the supported models for the thinking feature.